A procurement agent gathers supplier quotes through a lookup tool over many steps, and old tool output gets cleared as the job grows. On Claude Opus 5.5 it saved key prices before they vanished. After the move to Claude Opus 5.6, the developer sees early quotes missing from the final comparison.

The clearing is done by context editing, a beta feature that removes tool results. Claude 5.5 and earlier models get a warning before it clears them. Claude Opus 5.6 doesn't get that warning.

The developer should check whether the agent saves the results it needs in time, for example with the memory tool. If it doesn't, the tools that return those results belong in the `exclude_tools` option of context editing. For this agent, that means listing the quote lookup tool there.